A 99% reduction in audit costs, audit results produced 96% faster, and a 10-20% gain in audit accuracy: these three numbers describe what changed when one energy company automated its safety audits with Claude running on Google Cloud. The figures come from a customer case study published by Anthropic, and the company that they describe is AES.